Midway through a Claude agent's review of a solar installer's quote, the sales rep finds the roof measurements that should have been included from the start. The file has been uploaded with `client.Beta.Files.Upload`, giving a `file.ID`, and it now has to reach the run in progress.

That run is an open Claude Managed Agents session. In the Anthropic Go SDK, the beta call `client.Beta.Sessions.Resources.Add` attaches the file. It takes the session ID, and the file ID sits one level down, in the `BetaManagedAgentsFileResourceParams` field.

```go
resource, err := client.Beta.Sessions.Resources.Add(ctx, session.ID, anthropic.BetaSessionResourceAddParams{
    BetaManagedAgentsFileResourceParams: anthropic.BetaManagedAgentsFileResourceParams{
        FileID: file.ID,
    },
})
if err != nil {
    panic(err)
}
fmt.Println(resource.ID) // "sesrsc_01ABC..."
```

The attachment is called a resource and has an ID of its own. Detaching it later uses that `sesrsc_` ID.